**Giving the assistant a schedule and preferences without pasting**

Before asking her AI planner for trip ideas, Nadia copies her June appointments out of her calendar and retypes the airlines she likes. The two sets of information live in different systems, and she repeats the chore for every trip.

If the planner connects to those systems through the Model Context Protocol (MCP), she can select resources instead. A resource is a read-only data source that a server provides as context, and it is identified by a URI. In a multi-server workflow, the selection can span servers: `calendar://events/2027-06` comes from the Calendar/Email Server, while `travel://preferences/europe` and `travel://past-trips/spain-2023` come from the Travel Server.

The AI application first reads every selected resource to gather context for the model, such as free dates, preferred airlines and hotel types. With that context, the model then follows the prompt Nadia invoked, for example "Plan a vacation".